Priya covers six industrial companies at a small research shop. Each quarter, new results and revised outlooks leave her spreadsheets out of date, and she wants help with bringing the numbers current.

Anthropic's GitHub repository `anthropics/financial-services` has a skill for this job, called `model-update`. A skill here is a set of workflow instructions kept in a `SKILL.md` file. This one belongs to the `earnings-reviewer` agent plugin and sits at:

```
plugins/agent-plugins/earnings-reviewer/skills/model-update/SKILL.md
```

The skill updates financial models with new data, whether that is quarterly earnings, management guidance, macro changes or revised assumptions. It then adjusts estimates, recalculates valuation and flags material changes. The repository's README says its agents draft analyst work product for review by a qualified professional, so Priya remains responsible for verifying the output.